A Compliance Access Key with the `read:compliance_activities` scope is the credential for the Access Transparency transparency log (beta), the append-only signed record of Access Transparency events that Anthropic keeps for your organization. The same key and scope serve the Compliance API Activity Feed, and the log has no permission of its own. As a result, a key that reads the feed for an organization or for its parent also reads the entire log, down to the event fields stored in entry bundles (the log's batches of leaf bytes).